**Q: Claude Code 2.1.339 won't launch on one of our Linux machines. What changed in what it needs to start?**

Version 2.1.339 of Claude Code changed the binaries for every platform to be compiled ahead of time. On Linux and macOS they need a stack limit of at least 540 KB. They also ignore `BUN_INSPECT` and most `BUN_OPTIONS` flags.

On Linux, check three further conditions, because Claude Code may fail to start under any of them:

- with `vm.overcommit_memory=2`
- at some `ulimit -d` values under 7 GB
- when running as x64 under Rosetta with its cache on

These are possible failures rather than certain ones, and the `ulimit -d` problem affects only some values below 7 GB.